**Q: Am I right that I should double-check the SDK and API names before shipping my Zoom Video SDK Unity app, even if they came from the Zoom plugin's guidance?**

Yes. The Video SDK Unity 5-Minute Preflight Runbook, part of the partner-built Zoom plugin in Anthropic's knowledge-work-plugins repository, warns that SDK and API names can drift by version. It says to validate current names against the docs or raw docs before release. The official docs it lists are https://developers.zoom.us/docs/video-sdk/unity/ and https://marketplacefront.zoom.us/sdk/custom/unity/index.html. For raw docs, it points to these repository paths:

- `tools/zoom-crawler/raw-docs/developers.zoom.us/docs/video-sdk/unity/`
- `tools/zoom-crawler/raw-docs/marketplacefront.zoom.us/sdk/video-sdk/unity/`